The owner of several cafés is tired of updates that say the week was up in places and down in others. She needs to know which shop is slipping, by how much and for how long.

Anthropic's small-business plugin addresses this in the output template of its report-builder skill, which says each finding should name the specific record or group and the number. Its sample report, a "Monday operating pack," includes these lines:

```
- Portland did USD 6,100, down 22% year over year. Every other location is up.
```

```
- Portland's drop is four weeks running now, not a one-week blip. Worth a look at
  staffing or local competition before it becomes the quarter's story.
```

The template points out what this summary does: it names the location, gives the number, states how long the trend has run and proposes a next step. A line like "Sales were mixed," it notes, would have said nothing.